**Q: First time building a chatbot on Claude. I don't know the model IDs, how to show text as it arrives, or how function calling works. How much of that is in the `claude-api` skill?**

All three are in its Messages API material. The skill, an Agent Skill bundled with Claude Code, carries current model IDs, context window sizes, and pricing. Its streaming patterns give implementation details for chat UIs and incremental display. For function calling, also called tool use, it has the concepts plus examples in your language, including the beta tool runner where one is available.

It also includes SDK docs for your project's language, spanning installation, quick start, common patterns, and error handling, and detailed guidance on avoiding frequent integration mistakes.